**On-call runbook: HTTP 413 responses from the Inference hooks endpoint**

*Service:* the AI security server that returns allow or deny verdicts for Inference hooks (Claude Enterprise). *Feature:* file checks, in beta.

**Why this alert is urgent.** A webhook failure is any response other than HTTP 200 with a parseable verdict, and a `413` on a file frame is one. If **Failure handling** is set to **Allow the request**, every rejected file goes through without inspection. Unless the organization is in shadow mode, the failures also add up toward the circuit breaker, and when it trips, prompt checks stop along with file checks.

**Step 1: find out whether content is on.** A file frame with no content is small. Once an Owner enables **Send file content**, a frame runs about a third larger than the file, so the default 30 MiB size limit yields bodies of up to about 40 MiB. Anthropic doesn't compress requests.

**Step 2: compare the body limit with 64 MiB.** No frame of any kind goes above 64 MiB, and the server has to accept bodies up to that size before content is turned on. Many servers ship with far lower defaults.

**Step 3: if the limit can't be raised now,** ask an Owner to reduce **Largest file size (MB)** until file frames fit. Prompt frames stay the same size, so a `413` on a large prompt frame needs the server-side fix.

**A false lead.** Frames showing `sensitivity_labels.type` `unreadable` with `reason` `too_large` aren't related to this alert. That reason says the file's label data, or the structure holding it, takes more than the label read allows. It has no connection to the organization's file size limit, and changing that setting won't clear it.